Ingrid administers cloud keys for a company that uses its own encryption keys with Anthropic Workspaces. She is writing the policy for an AWS KMS key and needs the value that ties the key to one Workspace's data. Her colleague, who handles Azure, asks whether he needs it too.

The value is `compartment_id`, a read-only attribute in `items` of the `anthropic_workspaces` data source in the Anthropic Terraform provider. It identifies the Workspace's encryption compartment. For an AWS KMS customer-managed encryption key (CMEK) that isn't bound to a user profile, Ingrid references it in the KMS key-policy condition so that the key is scoped to that compartment. Her colleague can skip it: on GCP and Azure, Anthropic enforces the compartment binding automatically, so the key configuration does not need to reference the value. The CMEK integration guide gives the required key configuration.